`srt-proxy --version`, in Anthropic's Sandbox Runtime (srt), prints one line on stdout, `srt-proxy <version>`, with the package version (such as `1.2.3`), and exits 0. The flag overrides everything else wherever it appears on the command line: no other flag is read or checked, no descriptor is opened and nothing is bound. The spelling `srt proxy --version` behaves differently, because `srt` itself answers it and gives the version alone.

```sh
srt-proxy --version
srt proxy --version
```